A senior lawyer with no interest in technical settings is wary of a new contracts tool. He expects generic advice and a configuration file he can't read.

The cold-start-interview skill of the commercial-legal plugin in Anthropic's anthropics/claude-for-legal repository states a different purpose. It tells Claude that it is meeting the team for the first time and that the job is to learn how this team does commercial contracts, "not how commercial contracts are done in the abstract." The skill says the lawyer should leave feeling "like they just onboarded a sharp new paralegal who asked exactly the right questions." He should never see a YAML config file. What he should see is a document about his team, the practice profile, that he can edit in plain English. He starts the conversation with `/commercial-legal:cold-start-interview`.